# Worked example: placing instructions, skills and settings for self-hosted Claude Code sessions

Dana operates runners for a self-hosted environment, which runs Claude Code cloud sessions on her company's machines (public beta, Team and Enterprise plans). She has four things to put in place.

**1. "Always run the linter before committing."** Her first idea is a memory file under `~/.claude/projects/` on the host. It would do nothing, because the runner's snapshot of `~/.claude/` skips `projects/`, and files there don't switch auto memory on. Except in Claude Tag sessions, auto memory defaults to off. Dana writes the rule in the repository's `CLAUDE.md`; the one in the runner image would also work.

**2. Conventions for PR Steward.** A PR Steward session loads no `CLAUDE.md` or rules file from the runner, whether from the image or from the checkout. It reads the repository's instruction files from the default branch, so Dana merges the conventions there.

**3. A changelog skill for a nightly task.** The skill is enabled on Dana's claude.ai account, so Claude Code downloads it into the config directory of sessions she starts herself. A cloud scheduled task run doesn't receive its owner's skills, and sessions that send model requests to Bedrock or Agent Platform download none. She adds the skill to the runner image. Committing it to `.claude/skills/` in the repository is the alternative outside a project thread.

**4. Settings for one repository.** She commits `.claude/settings.json`, which layers on the image's user-level baseline outside a project thread. Some sessions clone two repositories, and then at most one repository's file applies. Sessions also read `managed-settings.json` from the image's standard system path.